Three unlabeled strings sit in a handover note for a crossword publisher's clue-checking service on Azure Kubernetes Service (AKS). They start with `svac_`, `wrkspc_` and `fdis_`. The new maintainer has to place them in the federation rule, the Workload Identity Federation resource that lets the pod's Microsoft Entra token be exchanged for Claude API access.

The prefixes settle it. An `fdis_...` ID names the federation issuer and goes in `issuer_id`. A `svac_...` ID names the service account and goes in `target.service_account_id`, beside `target.type` set to `"service_account"`. A `wrkspc_...` ID names the workspace and goes in `workspace_id`.

```json
{
  "name": "azure-inference-worker",
  "issuer_id": "fdis_...",
  "match": {
    "audience": "<APP_ID>",
    "claims": {
      "oid": "9f8e7d6c-1a2b-3c4d-5e6f-...",
      "tid": "<TENANT_ID>"
    }
  },
  "target": {
    "type": "service_account",
    "service_account_id": "svac_..."
  },
  "workspace_id": "wrkspc_...",
  "oauth_scope": "workspace:developer",
  "token_lifetime_seconds": 600
}
```

This example rule, `azure-inference-worker`, sets `oauth_scope` to `workspace:developer`.